**How to restart a stalled Claude Code supervisor**

The supervisor is the background process that hosts the sessions listed in Claude Code's agent view (research preview). When attaching to a session, peeking at one, or running `claude logs` reports that the background service did not respond, the supervisor has likely stalled.

**1. Stop it while keeping the sessions.** The `--keep-workers` flag keeps background sessions running through the restart.

```bash
claude daemon stop --any --keep-workers
```

**2. Start a new one** with `claude agents`. On macOS and Linux you have about a minute after the old supervisor ends; past that, the sessions stop.

**3. If the error returns after you saw `stopped`**, and you're on macOS or Linux with Claude Code older than v2.1.300, run `claude update` and repeat both commands.

**4. If the stop command printed one of these messages instead**, the old process wasn't stopped. Take the matching action, then run `claude agents`.

- `could not be verified as the daemon, so it was not signalled` (all platforms): identify the program with that process ID. Stop it if it's your own supervisor and leave any other program alone. Then delete `~/.claude/daemon.lock`.
- `is still running after SIGKILL` (macOS, Linux): wait for the process to exit, and restart the computer if it never does.
- `was not sent SIGKILL` (macOS, Linux): run the stop command again. If the process remains, inspect it with `ps -ww -o args= -p <pid>`. Claude Code started with `daemon` is a supervisor, so run `kill -9 <pid>`. Leave anything else running, and delete `~/.claude/daemon.lock` if `claude agents` then can't start a supervisor.
- `supervisor (pid=<pid>) is still running` (Windows): run `taskkill /PID <pid>`.